Claude API requests carry a maximum of 20 Agent Skills each. An Agent Skill is a directory holding a `SKILL.md` file and any bundled scripts or resources. Some organizational roles depend on more Skills than one request can hold. Two approaches are worth considering in that case: consolidate narrow Skills into broader ones so that fewer are needed, or route each request to a different Skill set chosen by the type of task.